**Q: When the weather API is down, my Rust MCP tool should return `Err(ErrorData)`, right?**

The Model Context Protocol weather server example for the Rust `rmcp` crate does something different. When its request to the National Weather Service fails, the `get_alerts` tool returns a tool error result wrapped in `Ok`, built with `CallToolResult::error` and a text message naming the state:

```rust
let Ok(data) = make_nws_request::<AlertsResponse>(&url).await else {
    return Ok(CallToolResult::error(vec![ContentBlock::text(format!(
        "Unable to fetch alerts for {state}."
    ))]));
};
```

Here `make_nws_request` is the example's HTTP helper and `AlertsResponse` is the struct the API's JSON is parsed into. The example does use `Err(ErrorData)` elsewhere, for a failure to serialize the tool's structured content.